# One settings file, four languages: a design walkthrough for Claude Platform on AWS

A platform team keeps a single settings file with five optional entries and maps it onto the beta Claude Platform on AWS client in Go, C#, TypeScript and PHP.

| Entry | Go | C# (`AwsClientOptions`) | TypeScript, PHP |
| --- | --- | --- | --- |
| API key | `APIKey` | `ApiKey` | `apiKey` |
| Access key | `AWSAccessKey` | `AwsAccessKey` | `awsAccessKey` |
| Secret key | `AWSSecretAccessKey` | `AwsSecretAccessKey` | `awsSecretAccessKey` |
| Profile | `AWSProfile` | `AwsProfile` | `awsProfile` |
| Region | `AWSRegion` | `AwsRegion` | `awsRegion` |

The clients are `anthropicaws.NewClient()` in Go, `AnthropicAwsClient` in C#, `AnthropicAws` in TypeScript and `Anthropic\Aws\Client` in PHP. They are installed as follows:

```bash
go get github.com/anthropics/anthropic-sdk-go/v2/aws
dotnet add package Anthropic.Aws
npm install @anthropic-ai/aws-sdk
composer require anthropic-ai/sdk aws/aws-sdk-php
```

**If several credential entries are filled in.** The client picks one by rank. An API key comes first and is sent as an `Authorization: Bearer` header. The access key and secret key pair comes second and signs with AWS Signature Version 4 (SigV4). A named profile, also SigV4, comes third. Any of the three overrides the `ANTHROPIC_AWS_API_KEY` environment variable and the default AWS credential provider chain. To switch a service from a key to a profile, the team removes the key entry, because adding the profile alone changes nothing.

**If the region entry is empty.** No built-in region exists to fill the gap. The region feeds both SigV4 signing and the base URL, so a client that needs one and cannot locate it fails with an error. This holds for these four clients and for Python's `AnthropicAWS`. A service can omit the region entirely when it uses an API key and has `ANTHROPIC_AWS_BASE_URL` set to a base URL.